**Allow once and Always allow for MCP Apps**

**Allow once** and **Always allow** are the buttons to click if Claude asks for permission to display an MCP App, which is interactive UI that an MCP server renders inside a Claude conversation. Either one lets the app render inline. **Always allow** is meant for a server that you trust, and **Allow once** is the choice otherwise. You can meet this prompt when trying an example server in Claude Desktop and asking Claude to use it.